# Worked example: related companies and patents under the Anthropic SDK for Rust's CLA

This hypothetical applies the Individual Contributor License Agreement (CLA) v2.2 for the Anthropic SDK for Rust. Company A owns the copyright in a patch and makes the agreement with Anthropic, PBC.

**Who is "You"?** Section 1 gives that name to the copyright owner, or the legal entity the owner authorizes, making the agreement. For legal entities, the contributing entity and all entities controlling it, controlled by it or under common control with it form a single Contributor.

Suppose Company B holds exactly half of A's outstanding shares. Ownership of fifty percent (50%) or more is control, so A and B are one Contributor. With a smaller stake, B would still control A if it had direct or indirect power to cause A's direction or management, by contract or otherwise, or had beneficial ownership of A.

**Which patents are licensed?** Section 3 grants Anthropic, PBC and recipients of software it distributes a perpetual, worldwide, non-exclusive, no-charge, royalty-free patent license, irrevocable except as section 3 states. They may make, have made, use, offer to sell, sell, import and otherwise transfer the Work, meaning the products Anthropic, PBC owns or manages. Only claims licensable by the Contributor and necessarily infringed by the patch, alone or combined with the Work it was submitted to, are included.

**What if a recipient sues?** Company C, a recipient, files a counterclaim alleging that the patch constitutes contributory patent infringement. Litigation alleging direct or contributory infringement by the Contribution or the Work, cross-claims and counterclaims included, triggers termination whether it targets the Contributor or any other entity. C's patent licenses under the agreement for that Contribution or Work end as of the filing date.